Code that reads the channel list of the Claude Tag API (beta, Claude Enterprise organizations only) can meet channels that it never set up. Ordinary activity can add them: a first use of Claude in the channel, an allowed setting saved on it, or Claude being added to it in Slack, which normally has no such effect where Claude is off. All three stay allowed under Claude Tag read-only mode. What the mode refuses is setting a channel up by hand in claude.ai's administrative settings.